**Q: Our Amazon Bedrock access sits in a different AWS account. Am I right that the Claude apps gateway can call Bedrock under a role over there?**

Yes, as of Claude Code 2.1.281. That release added `assume_role` on the Claude apps gateway's Bedrock upstreams, which are the gateway's configured connections to Bedrock. With `assume_role`, the gateway assumes an IAM role through STS (the AWS Security Token Service) and calls Bedrock as that role. The role can be in another AWS account if needed, which covers your setup. There is also an optional mode that uses one session per developer.